**What "bound to a different conversation" asks of your history**

"Bound to a different conversation" is the 400 error the Messages API returns by default for Claude Opus 5.6 when a thinking block is sent back and something ahead of it has changed. The API compares three things: the system prompt, the tools, and the earlier messages. Omitting an empty thinking block can also fail the comparison, so those blocks belong in the history. Claude Opus 5.5 might accept the very same request.